**Q: I turned off "Block auto-updates" in the Enterprise Admin Console, but Claude Desktop still isn't updating on our devices. When does the block lift?**

It can take a launch or two. From Claude Desktop 7.37095.0, a device keeps the console's **Block auto-updates** switch from its last configuration download if the switch was on. Updates stay blocked at each launch until the app, at a launch, downloads a configuration with the switch turned off. The block ends at that launch or at the next one.

Have users restart the app so it downloads the new configuration at launch, and restart once more if updates are still blocked. Signing out also ends the block.